**Our developers use plugins in Code sessions of Claude Desktop on 3P, some of them on SSH hosts. I'd love for the plugins to update by themselves. What has to be reachable?**

For automatic plugin updates in local Code sessions of Claude Desktop on third-party (3P), allow two kinds of hosts: the host of every plugin marketplace that has auto-update turned on, and the hosts that serve that marketplace's plugins, `github.com` being one example. The in-app **Egress** list can leave these out, so add them by hand.

SSH hosts matter in newer versions. From Claude Desktop 20.3155.0 on, or from 19.39161.0 on with the Enterprise Admin Console, an SSH host must itself be able to reach those same hosts for the plugins installed on it.